A beta that began in November ended when Anthropic posted a Claude changelog entry moving its shared brainstorming board to general availability. The entry described the feature as "now generally available and out of the beta it entered in November." The feature in question, a shared board where teammates brainstorm together with Claude, is called Claude Whiteboards.